**Q: A streamed response from `claude-opus-5-6` ended with `max_tokens`, and the tool input was cut off even though the tool is strict. Is that a bug?**

No, the guarantee didn't cover that response. Strict tool use in the Claude API (`strict: true` on a tool definition) promises that the tool `input` strictly follows the tool's `input_schema` when the stop reason is `tool_use`. The stop reason is the value that tells you why the response ended, and `max_tokens` is an early stop, so a call can be left unfinished. The same caution applies to `schema_enforcement_failed` and to an `error` event. When streaming, run the tool calls only if the stream ends with `message_stop` and the stop reason is `tool_use`. Don't send the unfinished block back in your next request.